**Limiting a deploy pipeline's token to pushes on main**

A federation rule for a deploy pipeline can be limited to push events on `refs/heads/main` of one repository by pinning four JWT claims: `event_name`, `ref`, `repository_id` and `repository_owner_id`. Tokens minted under the rule act as a service account, carry `workspace:developer` and are scoped to the one workspace named in `workspace_id`. This configuration, with placeholder IDs, is the example usage of `anthropic_federation_rule` in the Anthropic Terraform provider (public beta).

```terraform
resource "anthropic_federation_rule" "example_federation_rule" {
  issuer_id = "fdis_01SDCCSbTxrXDpWc1phhtcfK"
  match = {
    claims = {
      event_name          = "push"
      ref                 = "refs/heads/main"
      repository_id       = "123456789"
      repository_owner_id = "987654321"
    }
  }
  name        = "prod-deploy-pipeline"
  oauth_scope = "workspace:developer"
  target = {
    service_account = { service_account_id = "svac_01SDCCSbTxrXDpWc1phhtcfK" }
  }
  workspace_id = "wrkspc_01AbCdEfGhJkLmNpQrStUvWx"
}
```